A game tester, Kwame, needs a character to keep walking across a level, which requires the arrow button to stay pressed for several seconds. He is using the Claude API to drive the test machine and wants an action that lasts longer than a tap.

The Claude API beta computer toolset has `hold_key` for this. Its tool use block carries `name: "hold_key"`, and its input type is `BetaComputerHoldKeyInput`. The action holds down a key or key-combination for a specified duration.

There is no separate naming scheme to learn, because `hold_key` uses the same key syntax as the toolset's `key` action, which presses a key. Names like "Right" and combinations joined with "+" are written the same way in both.

```json
{
  "type": "tool_use",
  "id": "walk_1",
  "name": "hold_key",
  "toolset_name": "computer",
  "input": {"text": "Right", "duration": 5}
}
```

This block holds the right arrow for five seconds.